**Labeling millions of short listings**

A secondhand-clothing marketplace needs a category for each new listing the moment a seller presses "post". Volume is huge, each job is tiny, and the developer's first attempt with a larger model feels slow and costly.

Among Claude Fable 5.2, Claude Opus 5.6, Claude Sonnet 5.6 and Claude Haiku 5.5, the fastest and least expensive is Claude Haiku 5.5. Its latency rating is Fastest, and pricing runs from $0.10 for input and $0.50 for output per million tokens. The word "from" marks those as starting prices, so the full price list belongs in any estimate.

Claude Haiku 5.5 keeps the 1M-token context and 128K max output of the other three, and its default effort on the Claude API is `medium`. Its thinking is adaptive but, unlike on those three models, is not marked always on. Its reliable knowledge cutoff is June 2026.